**Who checks what when evaluating generated code**

Judging whether generated code is accurate and answers the request is a separate job from checking whether it parses and contains only the requested code type. The Claude Academy course "Claude with Google Cloud's Vertex AI" splits the work accordingly. Accuracy and relevance, called Task Following, go to the model grader. Parsing and output shape, called Valid Syntax and Format, go to the code grader. A comprehensive evaluation comes from running both.